All three Terraform commands now halt for the engineer maintaining a ferry-timetable app. Since he signed in again this morning, each one ends with a message like this:

```text
Cannot tell whether the resource exists
```

His configuration already manages a service account and a federation rule through the Anthropic Terraform provider on the Claude API. When a federation profile or login lacks the `org:admin` OAuth scope, the API returns "not found" for service accounts, workspace service accounts and federation resources. Terraform can't tell whether they still exist, so `terraform plan`, `terraform apply` and `terraform destroy` stop and keep the resources in state.

To fix it, he gives the provider block that manages those resources a credential with `org:admin`, then runs the command again. The credential's user or service account needs the admin organization role.